**Reference Index: Fax.Plus Tools for Claude, Sorted by Prefix**

Fax.Plus is a cloud fax plugin for Claude. Its Claude marketplace listing offers a signed contract, a patient referral and an insurance form as examples of what users fax with it, and it names 24 tools. Each tool name starts with one of five prefixes, which this index uses for sorting.

**create (2 tools).** Both concern contacts: `create-contact` and `create-contact-group`.

**list (6 tools).** For faxes and the outbox, the names are `list-faxes` and `list-outbox-faxes`. Contacts have `list-contacts` and `list-contact-groups`. The remaining two are `list-members` and `list-numbers`.

**get (10 tools).** This is the largest group.
- Faxes: `get-fax`, `get-fax-report`, `get-fax-thumbnail`
- Files: `get-file`, `get-file-page`
- Outbox: `get-outbox-fax`
- Users, members, numbers and tokens: `get-user`, `get-member-details`, `get-number`, `get-token-info`

**delete (4 tools).** The listing shows `delete-fax` and `delete-outbox-fax` on the fax side, and `delete-contact` and `delete-contact-group` on the contact side.

**bulk-update (2 tools).** One names faxes, `bulk-update-faxes`, and the other names the outbox, `bulk-update-outbox-faxes`.

Sorted by subject instead of by prefix, the same 24 names fall into four sets. Eight tools refer to faxes and files, four to the outbox, six to contacts and contact groups, and six to users, members, numbers and tokens.